The brief, in step 4 of Anthropic's single-agent-loop-kit skill, is the input a main agent gives a subagent that it calls as a tool, and the step makes it a set of required fields. Whatever the subagent cannot work without, such as the serial number or the order id, becomes a required parameter of the tool and is passed through as given. Free text is for the question only. The stated reason: "A fact that lives in a free-text brief is a fact the main agent can leave out."